A product director is tired of hearing that developers "feel faster" with AI help. She wants a count of finished work that reached users, before and after.

One such count appears in Anthropic's customer story about Classmethod, a Japanese cloud integrator that adopted Claude Code, a command-line AI coding tool. The measure was merged pull requests, meaning proposed code changes that were accepted into the codebase. According to the story, Classmethod's code contributions shipped to production rose from 108 merged pull requests in January to 165 in May-June, which enabled the team to deliver features and fixes faster.

When quoting the numbers, the director should keep the period labels attached, because the first figure is given for January and the second for May-June.